Letting a policy owner know about a newly assigned compliance gap depends on three things in the Regulatory Counsel plugin of Anthropic's claude-for-legal repository: a Slack MCP connection, a value in `owner_slack` (the owner's Slack user ID or handle), and the user's explicit approval of a previewed message. With all three in place, the DM goes out and the tracker entry is marked `notified: true`. Without Slack MCP, the unsent notice is recorded in the status report so someone can follow up by hand. These instructions to Claude come from the plugin's gap-surfacer skill.